Anthropic's customer stories page, at claude.com/customers, is a collection of accounts from organizations that are putting Claude to work. Its browsing area, headed "Browse more customer stories," has four filters: industry, product, company size and region. Listed titles include "Pictet turns weeks of work into hours with Claude Code," "How Satispay's engineers write 75% of their code with Claude" and "Quantium scales Claude across Australia's largest enterprises."